A difference of less than USD 0.50, measured after adjusting for fees, is small enough for a PayPal item to be marked RECONCILED against its QuickBooks bank deposit. The adjustment subtracts `transaction_info.fee_amount.value` from `transaction_info.transaction_amount.value` in the PayPal settlement report, which yields the net payout. Both the threshold and the calculation are instructions to Claude in month-end-prep, a skill of Anthropic's small-business plugin.